After an AI experiment burned through a lot of usage and produced nothing, a junior developer debates whether to tell anyone. At DoorDash, co-founder and CTO Andy Fang wants that story told. Speaking with Boris Cherny, creator of Claude Code at Anthropic, for Office Hours, Fang said each team needs its own channels and forums where people feel comfortable sharing both wins and shortcomings. He said that showing something cool is no more important than showing "here's this workflow that I tried that didn't work" or an integration that "wasted a bunch of tokens," tokens being the units of model usage that people at DoorDash receive budgets for. Fang described this as a mindset he has tried to encourage across the organization, and he tied it to writing such lessons down so that both people and agents can learn from them.